Priya runs a small scheduling startup and has built a server that lets Claude look up bookings. Her customers are scattered: some use Claude in a browser, some on a laptop app, some on their phones between appointments. She had sketched four separate launch tasks on her whiteboard, one for each place.

One listing covers that reach. When an MCP connector or a plugin bundle is published in the Claude directory, the listing appears in a single directory shared by claude.ai, the Claude desktop app, the Claude mobile apps, and Cowork. Priya watches her submission in the developer portal at claude.ai/directory/manage. For a connector, **Approved** means it isn't in the directory yet; someone who can edit the listing selects **Publish**, and the status becomes **Published**. Had she shipped a plugin instead, she would also need to check which of its components load on each surface.